Major protocol deviations, in Anthropic's clinical-trial-protocol skill (anthropics/healthcare on GitHub), are departures from the protocol that affect participant safety, rights or welfare, or that affect data integrity or study results. The skill gives four examples for the preliminary protocols it drafts: enrollment of an ineligible participant, administration of the wrong dose, failure to obtain informed consent, and failure to report a serious adverse event (SAE).